**`compact-2026-09-04` and `inline-tools-2026-09-15` side by side**

`compact-2026-09-04` and `inline-tools-2026-09-15` are two newer Claude API betas that supply append-only forms, in which nothing already sent is changed, for models with preserved thinking such as Claude Fable 5.1. The first is on-demand compaction, for background and keep-tail compaction; the Compaction and preserved thinking page names its models and platforms. The second covers tools learned mid-session, same-name tool changes and connectors that re-list. Availability on the target platform should be checked before relying on either.